**Feature sources at Gate 3 of rfq-to-quote**

At Gate 3, the estimator's checkpoint in the `rfq-to-quote` skill of the Claude for Manufacturing plugin, Claude shows every modelled feature together with its dimension and its source. The source of a feature is either the drawing view and zone it was read from or the general note that was applied to it. The skill gives its reason directly: "A feature list with no sources asks the estimator to re-read the drawing to check it".